Valid placement for a mid-conversation `system` message with content (`text`, `tool_addition` or `tool_removal` blocks) depends on both neighbors in the Claude Messages API, on select models. Directly before it must be a `user` turn, `tool_result` turns included, or an `assistant` turn ending in a server tool result. After it must come an `assistant` turn or the end of `messages`. Other positions return a 400 error. This order is accepted:

```json
[
  {"role": "user", "content": "Draft a cover letter."},
  {"role": "system", "content": "Keep drafts under 200 words."},
  {"role": "assistant", "content": "Dear hiring manager, ..."}
]
```